If customers tend to send complex, open-ended questions, a support team may not want to program the many ways a user could phrase each one, or to reply with scripted text. If the team also values chats that sound natural and take context into account, it has a second requirement to meet. Both needs are considerations that favor Claude over other large language models (LLMs) when choosing a model for a customer support chatbot.